**Q: First time handling this: Claude sent `"region": [400, 120, 700, 260]`. What is it asking my browser to do?**

That's the input of `zoom`, a member of the browser use tool (`browser_toolset_20260801`) meant for closer inspection of small text or controls. Where `screenshot` captures the whole viewport, `zoom` returns a cropped, upscaled `image` of one part of it.

The four numbers are viewport pixels in the order `[x0, y0, x1, y1]`. Your example spans x from 400 to 700 and y from 120 to 260. Crop that rectangle, enlarge it, and return it in an `image` block, which this member's result requires.

Without a `tab_id`, use the active tab. The API doesn't enforce input bounds, so check the values against your viewport before cropping.